While timing a driving school's prototype chat, which offers car insurance estimates to new drivers, a tester finds that the pricing step takes one second whatever the car. The developer built it from Anthropic's example customer support agent (Anthropic Python SDK, `claude-opus-5-6`), and the pause is deliberate.

In that example, `get_quote` is the function the application runs when Claude requests a quote through client-side tool use, and it is only a stub. It simulates a delay with `time.sleep(1)` and returns a fixed 100, the monthly premium in USD:

```python
import time

def get_quote(make, model, year, mileage, driver_age):
    """Returns the premium per month in USD"""
    time.sleep(1)
    return 100
```

None of the five arguments affects the result. To offer real prices, the school replaces the function body with a call to an HTTP endpoint or a database.